A single Admin API request enables Enterprise Frontier Safeguards (EFS) on an existing Claude Platform workspace, attaching the bucket and switching off Anthropic Human Review together. The bucket appears twice in that request, identically in each storage field. In C# and Go the fields are `TranscriptsStorage` and `SafeguardsStorage`, and in Java and PHP they are `transcriptsStorage` and `safeguardsStorage`. Their snake_case names are `transcripts_storage` and `safeguards_storage`.